**Exercise: sort four MCP servers by connection method**

A company runs four Model Context Protocol (MCP) servers and wants Claude to use all of them. Decide how each one should be connected. One option is an MCP tunnel, which gives Claude a route to a server it otherwise couldn't reach because the server is private.

| Server | Network position | Who uses it |
|---|---|---|
| Knowledge base search | Can't have a public endpoint | An app built with the Messages API |
| Project tracker | Inbound traffic from Anthropic's IP addresses can't be allowed | Employees working in claude.ai |
| Product catalog | Reachable from the internet | An agent on Claude Managed Agents |
| Help center | Reachable from the internet | Employees working in claude.ai |

**Answers**

The knowledge base server matches the first case for a tunnel, a server with no possible public endpoint. Its consumer is a Messages API app, so the tunnel belongs on Claude Platform, as it would for a Managed Agents agent. The feature is a research preview there, and the company must request access.

The project tracker matches the second case, blocked inbound traffic from Anthropic's addresses. Since the organization's members will use it in claude.ai, the tunnel goes in Claude Enterprise, where tunnels are available and the Anthropic account team is the one to ask for access.

The product catalog needs no tunnel and is connected through the Claude Managed Agents MCP connector. The help center is added as a custom connector in claude.ai. The third direct option, the Messages API MCP connector, would serve a Messages API app calling either public server.